About 140 MB of events build up over 10,000 turns in a session of self-hosted Claude Managed Agents. Sessions that have grown to hundreds of megabytes can end for good after an upgrade from 0.16.0 or earlier. Two changes protect them: more memory for the server, and a value of `limits.max_event_read_bytes` that exceeds the size of the session's events.